**Kinds of loops in Claude Code**

Turn-based, goal-based, and proactive loops mark out the range of loops that can be designed in Claude Code. Someone who wants hands-on advice on building across that range can turn to a blog guide devoted to it, titled "Loop engineering: getting started with loops". For the broader, conceptual view of the agentic loop that is not specific to the Claude Agent SDK, the place to look is "How Claude Code works".